**`respondToBashCommands` in Claude Code**

`respondToBashCommands` is a Claude Code setting in `settings.json` that controls whether Claude replies to the output of `!` shell mode commands. Set it to `false` and the output is added to context with no response:

```json
{
  "respondToBashCommands": false
}
```

Otherwise, Claude responds automatically once the output lands in the transcript. Running `! npm test`, for instance, gets you an explanation of the failures without a second prompt. Each such response costs the same as sending a normal prompt.